**Q: First time scripting access groups for our Anthropic organization in Go. How do I create a group and see the ones we already have?**

These are RBAC (role-based access control) groups, handled by `client.Organization.RBACGroups` in the Anthropic Go SDK (anthropic-sdk-go). Creation uses `New`, which takes a context and `anthropic.OrganizationRBACGroupNewParams`, sends POST /v1/organizations/rbac_groups, and returns the group as `*anthropic.RBACGroup`. Listing uses `List`, which takes a context and `anthropic.OrganizationRBACGroupListParams`, sends GET to that same path, and returns a page typed `*pagination.PageCursor[anthropic.RBACGroup]`. An `error` accompanies each result.

```go
// body: anthropic.OrganizationRBACGroupNewParams
group, err := client.Organization.RBACGroups.New(ctx, body)
if err != nil {
	return err
}

// query: anthropic.OrganizationRBACGroupListParams
page, err := client.Organization.RBACGroups.List(ctx, query)
```